A team's release-notes generator uses an agent that reaches GitHub through an MCP server, a tool server at a URL. The developer is looking for somewhere to put the access token next to the server's address in the agent definition.

In Claude Managed Agents, a beta API, authentication does not go in the agent's `mcp_servers` declaration, which carries entries like `{type: "url", name: "github", url: "https://api.githubcopilot.com/mcp/"}`. Credentials for MCP server URLs are stored in a vault, and the session attaches that vault through `vault_ids`. With the Ruby SDK, given a `vault` that already holds the credential:

```ruby
session = client.beta.sessions.create(
  agent: {type: "agent", id: agent.id, version: agent.version},
  environment_id: environment.id,
  async_tools: {type: "enabled"},
  vault_ids: [vault.id]
)
```

`vault_ids` is an array, so a session can attach one vault or several. The `agent` argument here uses the typed hash form, which names both the agent's ID and its version.